**Q: If I add our Purview labels to the block list on the Microsoft 365 connector in Claude Desktop, can I stop worrying about our SharePoint permissions?**

No. The sensitivity label list (`sensitivityLabels` in the `managedMcpServers` entry of Claude Desktop's local Microsoft 365 connector) restricts Claude from reaching files that carry the Microsoft Purview labels you list. It does this even when the signed-in user can normally open those files. The list has gaps, though, because not all files or surfaces are covered. Teams messages, text files, calendar events, and files that users upload are among the things it doesn't block. The setting should not replace your organization's own access controls, so keep managing your SharePoint permissions as you did before adding the list.